**When a retired parameter raises an error**

A retired parameter in Anthropic's Python SDK normally keeps working and emits a `DeprecationWarning`. An exception replaces the warning in one situation only, according to CLAUDE.md in `anthropics/anthropic-sdk-python`: the old behaviour cannot be honoured at all. One flag reached that point when both of the behaviours it selected between had ceased to exist. Callers get a `TypeError` with a message telling them what to pass in its place, raised in `lib/tools/_deprecations.py` by `reject_unrestricted_paths`.